**Q: With dozens of subagents running in a dynamic workflow, won't all their output flood my main Claude Code session?**

It stays out of the session. A dynamic workflow runs as a JavaScript script in the background, and the intermediate results from its subagents are held in script variables. The session that launched the workflow receives whatever the script hands back with `return {...}`.

In a fact-checking workflow, for instance, each verifier produces a verdict and quotes the lines it relied on. All of that lives in variables inside the script, and only the final compiled report reaches the launching session, which keeps Claude's context clean. You can name the result you want in your prompt, such as "Return this report as the workflow result."